**Review notes on an onboarding plan that uses a Claude invite link**

The draft plan is for a Claude Enterprise organization on a sales-assisted plan without single sign-on (SSO). It proposes adding teammates through an invite link, a shared link that replaces individual email invitations.

**Draft: "Only an Owner can enable the link."**
Admins can enable it too. They go to Organization settings > Members, click "Add member," and turn on Invite link in the "By invite link" tab. Organization settings > Organization and access is an additional route for Owners and Primary Owners.

**Draft: "Find the link somewhere in settings and post it."**
Spell out the location. The link is in that same "By invite link" tab, and the button to its right copies it. The plan can then name where it will be shared, such as a Slack channel, an email thread or a team wiki.

**Draft: "We will review every joiner through the new member approval setting."**
Joins by link generally bypass that setting. If members must be reviewed before they join, the plan should use individual email invitations instead.

**Draft: "Our seat limit is the maximum the plan allows."**
That definition belongs to self-serve Team plans, where the number of purchased seats isn't the limit. On sales-assisted plans, and on plans purchased through AWS Marketplace, the limit is the number of seats purchased. Self-serve Enterprise plans have no seat limit once the plan is purchased, but that rule does not cover this organization.